**Email, CRM note and report compared: three outputs of a ticket-deflector refund denial**

The refund-denial example for ticket-deflector, a skill in Anthropic's Small Business plugin, begins with a customer email forwarded by the owner. It continues through a PayPal transaction lookup, a HubSpot contact lookup, a policy check, a draft and the owner's approval. The refund approval prompt is skipped because no refund is issued. Three outputs follow, and their contents differ.

| Output | Destination | Contents |
|---|---|---|
| Reply | The customer, via Gmail | The refusal, its reason, the alternative and the next step |
| Note | The customer's HubSpot contact | "Ticket Deflector" label and date, transaction and amount, decline and reason, alternative offered, what is awaited, owner's commitment |
| Report | The owner | One line: reply sent, refund declined and why, alternative offered, note logged |

The clearest difference concerns a promise made during review. While approving the draft, the sample owner agrees to cover the repair if the manufacturer warranty claim is denied. The example leaves that contingent commitment out of the email and places it in the HubSpot note, where it can be found if the claim is denied. With its made-up data, the note reads:

> "Ticket Deflector — 2026-07-27: Refund requested on PP-5512-XXXX (USD 329, 14 months old). Declined — outside 60-day window. Offered manufacturer warranty claim (motor/gearbox, 2-year). Awaiting video from customer. Owner has agreed to cover repair cost personally if the warranty claim is denied."

The report to the owner is shorter and confirms that the offer was captured:

> Reply sent to Deb Whitaker · Refund declined, outside the 60-day window · Warranty claim offered, waiting on her video · HubSpot note logged, including your offer to cover the repair if the claim fails.